**Where do I add a service account to a workspace in the Claude Console? I'm a Workspace Admin, so I assume I'm allowed.**

Go to the Service accounts page at `platform.claude.com/keys/service-accounts`. Choose **Add to workspace**, either from the account's menu or on the account's own page. To check which service accounts belong to a given workspace, filter that list by workspace.

Being a Workspace Admin isn't sufficient by itself, because your organization role matters too. You can add a service account if you are an organization admin, or if you are an organization developer who is also a Workspace Admin in the target workspace. A Workspace Admin whose organization role is user doesn't meet either condition.